**A new `query()` call after a throw (TypeScript Agent SDK)**

A new `query()` call that resumes the session is how a TypeScript Claude Agent SDK application continues a conversation after an exception. The situation arises with streaming input, where an async generator supplies user messages as `prompt`. When the last response ends in an error result, the `for await` loop over `query()` yields that result and then throws. Catch the exception with `try`/`catch`, then start the resuming call to keep talking with Claude.